Before a small publishing house can add an AI manuscript assistant to its editorial system, its one developer has to get the right library into the Maven build. He has been considering hand-written HTTP calls because he doesn't know the coordinates.

Claude Managed Agents is reached from Java through the Anthropic Java SDK. The groupId is `com.anthropic` and the artifactId is `anthropic-java`. This entry, shown with version 3.24.0, adds it to the project:

```xml
<dependency>
    <groupId>com.anthropic</groupId>
    <artifactId>anthropic-java</artifactId>
    <version>3.24.0</version>
</dependency>
```

Once Maven resolves the dependency, he can build a client with `AnthropicOkHttpClient.fromEnv()`. The Managed Agents resources are then available in the SDK's beta namespace, through calls such as `client.beta().agents().create(...)` for the persistent agent and `client.beta().sessions().create(...)` for each run that refers to it.